**When an Anthropic RBAC Group was created or last updated**

Two points in the history of an RBAC (role-based access control) Group can be read with Anthropic's public beta Terraform provider: the moment of creation and the moment of the most recent update. Both arrive as strings that hold RFC 3339 timestamps. The last update time is in `updated_at`, the creation time is in `created_at`, and the `anthropic_rbac_group` data source exposes them as read-only attributes.